A tech lead for a single booking app is about to create a brand-new repository just to hold written-up feature ideas. He is not sure that the extra repository is worth maintaining.

His team follows Anthropic's AI-native SDLC playbook, where each idea is captured as intent.md, a Markdown proto-spec, and stored in a shared, version-controlled place called the intent home. The right form of that home depends on how the code is organized:

- **One product:** the simplest choice is an `intent/` folder in the product repo. The chain of artifacts then sits next to the code derived from it.
- **Intent spanning many repositories:** only here does a dedicated intent repo justify its overhead.
- **A monorepo:** the intent home is a directory.

Since the booking app is a single product, he drops the new repository and adds an `intent/` folder to the existing repo.